**Which MCP protocol version do connectors in Claude Code cloud sessions negotiate, and can I opt out?**

Claude Code 2.1.299 (October 14, 2026) changed cloud session and Remote Control MCP connectors to negotiate MCP protocol version 2026-07-28 by default on installs that fetch no flags. That condition is part of the change: the new default was reported for installs that fetch no flags, and for these two kinds of connector.

To opt out of negotiating 2026-07-28, set this variable:

```
MCP_PROTOCOL_NEGOTIATION=legacy
```

Running `claude --version` shows whether your install is 2.1.299 or later and so includes the change.